**Worked example: a PR specialist reviews a month with Brand24 in Claude**

Consider a PR specialist who has a Brand24 project and needs to review the past month for a brand. She uses the Brand24 app, which appears in the Claude marketplace under the tagline "Analyze online discussions" and gives conversational access to social listening insights (findings about online discussions) from her Brand24 data. PR specialists are one of the app's intended audiences, along with marketers, agencies and analysts. Its listing says that it helps these users turn online conversations into actionable insights in seconds.

*Step 1: get the overview.* She types, "Summarize my project from the last 30 days." According to the Brand24 listing, this gives a concise account of key trends, spikes in mentions, changes in sentiment and the most important discussions.

*Step 2: follow up on a spike.* Suppose the overview shows a sudden rise in mentions. Her next message is "What caused this spike in mentions?" The listing presents this question as a quick way to identify the events behind sudden increases in visibility.

*Step 3: check the mood.* A rise in mentions does not show whether people were pleased or displeased, so she asks, "What's the current sentiment around my brand?" The listing says that the reply shows how people feel about the brand and names the topics driving positive or negative conversations.

After three messages she has asked for the month's trends, the events behind the spike and the current sentiment with its topics.